**Reading a Java client's options and configuring multiagent work**

To read the options that a client was configured with, Java code calls `options()`, a method introduced on 2026-10-09. That release also let single-argument factories take nested union values, supplied types for the unified analytics metrics of Chat and Cowork, and gave Managed Agents workflows, multiagent configuration and filtering by thread status. It was Anthropic Java SDK 2.71.0. Getters and builders on the structured output classes are one release older, from 2.70.0 (2026-10-08).